**What does an end-to-end test of a Claude Enterprise MCP tunnel actually involve? Do I need someone else to help?**

The test uses a member of your organization. That member finds the connector in their connector settings in claude.ai and clicks **Connect** to sign in. Next, they ask Claude to use one of the connector's tools. Within 2 minutes of the call, you read the log of the tunnel's proxy, `mcp-proxy`, and search for `request completed`; the log command for this test only looks back 2 minutes. Research preview tunnels in claude.ai can follow this procedure only on release 3.0.0 or later.